**`org:admin` and plans for objects removed outside Terraform**

`org:admin` is the scope that decides what some credentials see after an object disappears. In general, once an object is deleted or archived outside Terraform, the Anthropic Terraform provider's next plan warns that it is gone and proposes creating it again. Service accounts, workspace service accounts, and federation resources are the exception: a federation profile or login that lacks `org:admin` receives an error in place of that warning and proposal.